# Agents, Tasks and Permissions in Claude Code 2.1.20 to 2.1.32

Claude Code, Anthropic's agentic coding tool, can run agents in the background and track tasks. Releases 2.1.20, 2.1.30 and 2.1.32 each adjusted how that work is approved, measured and managed.

Approval changed in 2.1.20, when background agents were made to prompt for tool permissions before launching. The syntax of permission rules loosened in the same release: a rule such as `Bash(*)` became accepted and is treated as equivalent to `Bash`. Config backups were also made timestamped and rotated, with the 5 most recent kept, to prevent data loss.

Task management grew in 2.1.20 as well. The `TaskUpdate` tool gained the ability to delete tasks, and the `/copy` command was opened to all users.

Measurement came with 2.1.30. Results from the Task tool began including three metrics: token count, tool uses and duration. For cases where something goes wrong, that release added `/debug`, a command that has Claude help troubleshoot the current session. It also changed `/model` to execute immediately instead of being queued.

Multi-agent collaboration arrived in 2.1.32 under the name agent teams. The feature was released as a research preview, is token-intensive, and requires this environment variable:

```bash
CLAUDE_CODE_EXPERIMENTAL_AGENT_TEAMS=1
```

In order, then: 2.1.20 covered permission prompts and task deletion, 2.1.30 covered metrics and debugging, and 2.1.32 covered agent teams.